**Q: A colleague told me Claude Cowork needs NetSuite connected before it can build variance slides. True?**

No. The NetSuite connector is optional for building variance slides in Claude Cowork. Its job is to pull the actuals straight from the general ledger (GL) when no variance workbook exists yet. If you already have the workbook, Cowork can build the headline, drivers and outlook slides from that file, and you can leave NetSuite unconnected. Should you want it for the times when the workbook isn't ready, add it under Customize → Connectors in Cowork.